**Q: Keeping the Zoom access token in localStorage is fine for a web app, isn't it? I also print it to the console while debugging.**

Both habits are ones to drop. The Zoom plugin's authentication-flows guide, in Anthropic's knowledge-work-plugins repository, calls storing Zoom OAuth tokens in localStorage insecure and says that logging them leaks credentials. It recommends encrypting tokens at rest and, for web apps, using httpOnly secure cookies. Its example shows both the recommended and the discouraged patterns:

```javascript
// DO: Encrypt tokens at rest
const encrypted = encrypt(accessToken, process.env.ENCRYPTION_KEY);
await db.tokens.upsert({ userId, encrypted, expiresAt });

// DO: Use httpOnly secure cookies for web apps
res.cookie('zoom_session', sessionId, {
  httpOnly: true, secure: true, sameSite: 'strict', maxAge: 3600000
});

// DON'T: Store tokens in localStorage or log them
localStorage.setItem('zoom_token', token);  // INSECURE
console.log('Token:', accessToken);          // LEAKS CREDENTIALS
```